**Claude artifact invites before and after December 10, 2026**

The Claude changelog entry titled "Accept artifact invites with your existing Claude account" is dated December 10, 2026. It is filed under the product Claude, the feature Artifacts, and the account type Individual. The entry deals with one situation: a person is invited to an artifact, but the invite is sent to an email address that the person does not use with Claude.

| Question | Before the change | After the change |
|---|---|---|
| Which account can accept the invite? | A Claude account with the invited email address | The invitee's existing Claude account |
| Must the invited address be one the person uses with Claude? | Yes | No, when the artifact's owner is on a Pro, Max, or Ultra plan |
| Do company domain restrictions apply? | Yes | Yes, they still apply |

The old rule tied acceptance to the address on the invite. The changelog describes it in one sentence: "Before, you needed a Claude account with the invited address." Having a Claude account under some other address did not meet that requirement.

The new rule is stated this way: "You can now accept an artifact invite with your existing Claude account, even if it was sent to an email address you don't use with Claude." The announcement covers invites to artifacts owned by someone on a Pro, Max, or Ultra plan, and it leaves company domain restrictions in force.